A 400 error is what the Claude API returns when a tool loop edits or rebuilds Claude's thinking blocks before sending them back. Thinking blocks are the response blocks that carry Claude's reasoning, and in a loop that returns tool results they must be passed along as received. With the Python SDK, appending the response's content whole avoids the error:

```python
messages.append({"role": "assistant", "content": response.content})
```